A web console at Rafael's company lets staff open a running agent session from any browser tab. When someone joins while a long test suite is executing, the console can only say "working", because it missed the start of the call.

Version 0.3.333 of the Claude Agent SDK for TypeScript added `description` to `tool_progress` heartbeat messages, which are sent while a tool call is in progress. The field was added so that a host that connects in the middle of a call can say what is running.

It covers calls to four tools: Bash, PowerShell, Agent and Monitor. Rafael reads `description` from the next heartbeat and shows it in the status line. For other tools he keeps the generic "working" label.